**Design note: how the Lesson 5 exercise serves the lesson's goals**

"Being the human in the loop," the fifth lesson of Claude Academy's AI Fluency for Students, sets four goals for learners: understanding what it means to be "the human in the loop" in AI interactions, creating a personal AI collaboration policy grounded in their values, developing guidelines for responsible AI use in both academic and professional life, and building a framework for continued growth in AI Fluency.

The lesson's exercise works toward the policy. Its stated aim is a policy that is thoughtful, practical and one that the learner will actually follow. The Foundation Building step is short, at an estimated 10 minutes, and it happens offline: learners consider what the course taught them and write down first thoughts.

Part of that step turns the learner's attention to other people through four prompts:

- How would you want your classmates to use AI?
- What would you think if your professor used AI in different ways?
- How would you want employees to use AI if you were an employer?
- What uses of AI would make you uncomfortable if others did them?

The prompts span both settings named in the goals. Classmates and professors belong to academic life, while the employer question belongs to professional life. The last prompt applies to either setting.

Behind the exercise is one of the lesson's key takeaways: having a personal commitment to responsible AI use helps a person navigate ethical complexities.